**How would I spot a change to someone's Workflows setting for Claude Code?**

Look in the Compliance API activity feed, `GET /v1/compliance/activities`, for activities of type `claude_user_settings_updated`. You can narrow the results with the `activity_types[]` query parameter. Each such activity has an `updates` array describing which personal settings changed.

A `ClaudeCodeWorkflowsEnabled` update in that array means the Claude Code Workflows setting for cloud sessions was changed for the user. The setting `claude_code_workflows_enabled` is one of those whose changes are recorded. A page can hold fewer than `limit` activities while `has_more` is `true`, so keep paging until `has_more` is `false` before concluding that no such change exists.